**Troubleshooting the SDK browser toolset (Python and TypeScript, beta)**

In these entries, "driver" means the developer-supplied component that operates the browser for Claude.

**Claude asked to navigate, but the driver never received the call.** The SDK sends the driver only those calls that pass your configured checks. Review them, starting with any URL policy for `navigate` and any approval callback.

**The program should run on Amazon Bedrock, but requests go to the Claude API.** The default `Anthropic` client targets the Claude API. Create the SDK client for the platform you want. Besides the Claude API, the toolsets are in beta on Amazon Bedrock, Claude Platform on AWS, Microsoft Foundry, and Claude Models on Google Cloud in both its Anthropic managed and Google managed forms.

**It is unclear whether a model can be used.** Compare the ID with the supported list: `claude-fable-5-2`, `claude-mythos-5-2`, `claude-fable-5-1`, `claude-mythos-5-1`, `claude-fable-5`, `claude-mythos-5`, `claude-opus-5-6`, `claude-opus-5-5`, `claude-opus-5`, `claude-sonnet-5-6`, `claude-sonnet-5-5`, `claude-sonnet-5`, `claude-haiku-5-5`, and `claude-opus-4-8`.

**The browser toolset is still open after a run.** This is expected, since the tool runner never closes it. Close the driver yourself once all runs that share it have finished; in TypeScript, call `await browser.close()` in a `finally` block.

**The team plans to ship the driver from claude-quickstarts.** That example, written in Python and TypeScript to control Chromium over the Chrome DevTools Protocol (CDP), is not production code. Begin with a provider's driver, and write your own only if none fits.